A substitute once followed a plan that mentioned a graphic organizer, only to find that the handouts had none. The `k12-lesson-differentiation` skill in anthropics/k12-teacher-skills sets rules against that mismatch for the Worksheet tasks row of its ELA Tier Design table. The row is written last, by reading each tier's final student material from top to bottom and naming every printed task in order, within 40 words per cell. The list includes tasks with their printed scaffolds, tier-only add-ons by printed heading, the exit ticket, the "If you finish early" anchor task and the Reflect prompt. A sample reads "First read (annotation guide), Central-idea organizer, Summary". Items are listed rather than restated, since restating is the most common cause of an overlong plan. Nothing unprinted may be named, which excludes "on request" supports and dropped organizers, and no cell is copied from another tier.